The Dragonboat plugin for Claude is meant for three kinds of team: product, engineering and go-to-market. According to its marketplace listing, these teams can use it to work with live data and insight. The data comes from two places: Dragonboat itself, and the other tools that have been synced into Dragonboat.